An inventory script for a bakery chain's ingredient-ordering agent finds the database password and the inference provider's credential in the cluster, yet it reports the third stored secret as missing. The script looks for `cma-onprem-keys`, a name its author derived by pattern.

This deployment of self-hosted Claude Managed Agents was first installed on Kubernetes at 0.15.0 or earlier, and `earlierNames: true` in its server values file keeps the earlier object names through upgrades. The Secret holding the server API key and encryption key doesn't follow the usual substitution. Its standard name is `cma-server-keys`, and its earlier name is `cma-onprem-server`. The script should look for `cma-onprem-server`. The other two lookups worked because those Secrets do follow the pattern: `cma-server-db` becomes `cma-onprem-db`, and `cma-server-upstream` becomes `cma-onprem-upstream`.